Surveyors upload large roof photographs to an inspection app, and its developer intends to have Claude describe them through Amazon Bedrock. He checks the file sizes on disk and asks how big a picture may be.

For Claude's vision feature on Amazon Bedrock and Amazon Bedrock (bedrock-runtime), each image is limited to 5 MB, and that figure applies to the base64-encoded form. Base64 is the only image source available on those platforms, so he should measure the encoded data and keep it within 5 MB. Both Bedrock options also have a lower total request size, which matters when several roof photos go in one request.

Switching to Claude Models on Google Cloud (Google managed) would still leave a size constraint. That platform also takes only base64 images, and its request size limit is lower than the Claude API's.